**"One static file" for hand-written eval pages**

"One static file" is the packaging rule for a page written by hand in the `claude-api` skill's eval and hillclimb tooling. The page is a single self-contained `.html` file stored in the flow directory (`.claude/hillclimb/<flow>/` in the standard layout), and the script that builds it is kept next to it. If the inputs review happens first, the directory is created at that point. The file takes a name of its own and is never called `report.html`, which stays the builder's deliverable.